# Questions and Answers: Uneven Data in a MultiVI Analysis

These answers come from the MultiVI reference in the scvi-tools skill of Anthropic's bio-research plugin. MultiVI analyzes multiome data, in which RNA-seq and ATAC-seq (the two modalities) are measured in the same cells.

**My experiments differ in batch and in what was measured. What does MultiVI offer?**
Its listed capabilities are a joint latent representation learned across modalities, batch correction across experiments, handling of RNA-only or ATAC-only cells, and imputation of a missing modality.

**Can single-modality datasets join a full multiome dataset?**
Yes, according to the reference. A full multiome set can be integrated with an RNA-only set and an ATAC-only set. Mark cells that have both modalities with `mdata.obs['modality'] = 'paired'` in the MuData object. The absent modality should be missing or NaN, which means ATAC for RNA-only cells and RNA for ATAC-only cells. MultiVI is stated to handle this automatically during training.

**My multiome RNA and ATAC counts are in separate files. Is that usable?**
Separate AnnData objects loaded with `sc.read_h5ad` are an alternative to MuData, provided they hold the same cells in the same order. Compute `common_cells = adata_rna.obs_names.intersection(adata_atac.obs_names)` and subset both objects to `common_cells`.

**What if the ATAC matrix has a very large number of peaks?**
Peaks, the ATAC features, are first filtered at `min_cells=10` and binarized. If more than 50,000 remain, only the 50,000 with the highest summed accessibility are kept. The result goes into the `counts` layer.

```python
sc.pp.filter_genes(adata_atac, min_cells=10)
adata_atac.X = (adata_atac.X > 0).astype(np.float32)

if adata_atac.n_vars > 50000:
    peak_accessibility = np.array(adata_atac.X.sum(axis=0)).flatten()
    top_peaks = np.argsort(peak_accessibility)[-50000:]
    adata_atac = adata_atac[:, top_peaks].copy()

adata_atac.layers["counts"] = adata_atac.X.copy()
```